**`configs` reference for the browser use toolset**

`configs` is an object on the Claude API's `browser_toolset_20260801` entry whose keys are member tool names. Each value accepts two fields:

| Field | Default |
| --- | --- |
| `enabled` | `true`, but `false` for `javascript_exec`, `file_upload`, `read_console`, `read_network` |
| `defer_loading` | `false` |

`enabled` determines whether Claude is offered the member. `defer_loading` concerns deferring the toolset's definition for tool search and has to resolve to one value across all enabled members. Any member missing from `configs` stays at its defaults, so the object lists changes only.